Over several months, Luis's team lengthened the cleanup hook's time limit and adjusted other shutdown options on the containers that run Claude's coding sessions. He now keeps a spreadsheet to add up how long a shutdown might take, and he doesn't trust it.

The spreadsheet is unnecessary with Claude Code self-hosted runners, which execute cloud sessions in a self-hosted environment (public beta, Team and Enterprise plans). The rule of `--drain-wait-sec` plus 80 seconds holds only at default settings. With changed shutdown settings, Luis starts one runner with his actual flags and reads its startup line beginning `This runner needs up to`.

He sets the stop timeout, the supervisor's wait after `SIGTERM` before killing the runner, to at least that number. The figure already includes the `--drain-wait-sec` wait, so he doesn't add it again. If `--defer-shutdown-max-min` is set (Claude Code v2.1.238 or later), he uses the larger number printed next.